Mei's instructions to her bookkeeping agent say to open `/uploads/receipt.pdf`. After she attaches the receipt to the session, it sits under a long path ending in an ID, and she has been rewriting the instructions each time to match.

The Claude API lets her choose the location. On Add Session Resource, the beta Managed Agents endpoint `POST /v1/sessions/{session_id}/resources`, the optional body parameter `mount_path` sets the path at which the file is mounted in the container. It accepts a string of 1 to 4096 characters, or null. Its default is `/mnt/session/uploads/<file_id>`, which explains the long path she saw.

```json
{
  "file_id": "file_011CNha8iCJcU1wXNR6q4V8w",
  "type": "file",
  "mount_path": "/uploads/receipt.pdf"
}
```

With this body, the previously uploaded file named by `file_id` is mounted where her instructions expect it.